**How can I tell from telemetry whether an iOS Simulator action failed, why it failed, and how slow it was?**

Three attributes on Claude Code's `claude_code.host.mobile_simulator.action` OpenTelemetry event cover this. The event requires v2.1.213 or later and records actions handled by Claude Desktop's built-in iOS Simulator tools.

* `sdk_host.success` is the string `"true"` or `"false"`, taken from the final result of the tool call.
* `sdk_host.duration_ms` gives the call's running time in milliseconds.
* `sdk_host.error_type` appears when `sdk_host.success` is `"false"`.

The error attribute holds either a short category, such as `"no_device"` or `"tool_error"`, or the name of the error's type. It does not contain the error message, so it suits grouping failures by kind but won't give you the error's wording.